Two versions of a bedtime-story generator were tested overnight. In the morning the summary page lists numbers for the original prompt and nothing at all for the new one.

That page is the lite eval report from the claude-api skill's `build-report-lite.mjs`, where each variant (a version of the app under test) gets a column. A blank column has two possible causes. Either `grade` was not written as a `{metric_id: number}` dict, or every rep (repeated run of a case) of that variant finished with a non-ok `status`, such as the `status: error` recorded for an API error. The developer should look at both fields in the new variant's results to see which applies.

The lite report has one more check. Its header states a variant count and a case count, and both should match what was actually run.